Without any retry code in the application, a rate-limited Claude fast mode call is attempted again as many as two times, because the Anthropic SDK handles `429` errors itself by default. A developer who wants more or fewer attempts changes one option, and its name depends on the language. Go uses `option.WithMaxRetries()`, Rust uses `.max_retries()`, C# uses `MaxRetries`, Java uses `.maxRetries()`, and PHP and TypeScript use `maxRetries`. In Python the option is `max_retries`.